An investor relations associate is reading a generated preview of her own company and looks for the part where the executives' remarks from the last call are collected. No such heading exists, and she wonders whether something was left out.

Nothing is missing if the report came from the earnings-preview-single skill, which belongs to the S&P Global partner plugin in Anthropic's anthropics/financial-services repository. The skill tells Claude to take key management quotes from the most recent earnings call and weave them into the page 1 narrative where they are relevant. It explicitly says not to put them under a separate heading. The quotes serve as supporting evidence for the thesis points, so each sits beside the argument that it backs. They are formatted as indented blockquotes, which is what she should look for in the thesis text.